**Q: Doesn't Coefficient SuperAgent only have tools for querying data and drawing charts? I didn't think there was anything for Playbooks or sending.**

It has more than query and chart tools. Coefficient SuperAgent, the Claude marketplace data agent, lists three tools for Playbooks, which teams run for work they repeat: `coeff_list_playbooks`, `coeff_get_playbook` and `coeff_run_playbook`. A matching set covers tasks: `coeff_list_tasks`, `coeff_get_task` and `coeff_run_task`. Five further tools are `coeff_find_send_targets`, `coeff_send`, `coeff_list_conversations`, `coeff_poll` and `coeff_respond`. On sending, SuperAgent can share an answer or chart in Slack or by email, and Claude asks you to confirm first.